New member approval is the setting in which a Claude Team or Enterprise admin chooses between "Approve automatically" and "Require admin approval." It decides how join requests from organization discovery are handled, meaning requests from people who find the organization while signing up with a work email address. Its reach is wider than that, however: the same mode also applies to invitations that existing members of the organization send. The setting sits under User provisioning in Organization settings > Organization and access.